**Reference: the tools of the Adspirer Ads & Performance Marketing Agent**

The Claude marketplace listing for the Adspirer plugin names 18 tools. They can be sorted into two groups by how they are named.

Eight tools are named after a platform:

```
amazon_ads
chatgpt_ads
google_ads
google_analytics
klaviyo
linkedin_ads
meta_ads
tiktok_ads
```

The other ten are these:

```
audit_conversion_tracking
get_campaign_performance
get_connections_status
get_meta_campaign_performance
get_tool_schema
get_usage_status
monitoring_and_reporting
search_tools
start_here
switch_primary_account
```

The listing gives the tools by name only. Some of the names echo capabilities that it describes in prose, and two cases stand out.

The name `audit_conversion_tracking` recalls the measurement features. Conversion tracking is the recording of actions that an advertiser wants, such as a sale or a lead. According to the listing, Adspirer runs conversion-tracking audits and conversion-funnel diagnosis across GA4 (Google Analytics), Tag Manager and the Meta Pixel.

The name `switch_primary_account` recalls the features for teams with many accounts. The listing says the agent is built for agencies and in-house teams. For them it offers multi-account and multi-marketplace management, client reporting across an agency's whole book, and switching between brands in conversation.